# Planning for the second variant while building the first

Most evals of a Claude-powered application begin with one measurement, the baseline. Soon someone rewrites a prompt or switches models and wants a comparison. The Claude API skill calls each such version a variant and calls the repeated cycle of trying variants hillclimbing. Its eval workflow shapes the runner, the program that executes and grades cases, for that cycle from the start.

The starting point depends on the project. With no runner in place, the developer copies `shared/evals/report/runner-scaffold.mjs` into the repo and supplies `loadCases`, `runCase` and `gradeCase`. An existing runner stays, provided someone confirms before the loop begins that it has the same properties as the scaffold.

Several of those properties serve the later rounds. The command line offers `--variant`, `--model`, `--reps` and `--timeout-s`. Filenames carry the repetition, and runs can resume. The scaffold handles a frozen pairwise reference and only reads `_state.json`. Together these turn the addition of `v2` into one flag where a less prepared script would need a refactor.

A runtime is the remaining question. Either `node` or `bun` executes the scaffold and the skill's report builders, so the one found on PATH is used. Many Python-only projects have neither, and they are not asked to install one for the runner. They write it in their own language and reproduce the scaffold's output, with fields taken from `shared/evals/report/SCHEMA.md`:

| Output | Form |
|---|---|
| Per-case results | rows in `results.jsonl` |
| Transcripts | `traces/<id>_rep<k>.json` |
| Errors | `errors.jsonl` |
| Variant directories | `baseline` or `v<N>` |

The directory names are strict. A report builder silently ignores a name such as `v1-better-prompt`.